Two keys at one level, as in `{"a": "hello", "b": "world"}`, can come from two different Java classes. In structured outputs with the Claude Java SDK, where a class defines the JSON schema of the response, that happens if `a` is declared in a parent class and `b` in its child:

```java
static class Base { public String a; }
static class Derived extends Base { public String b; }
```

Using `Derived` as the schema class merges both fields into the same object. This is the effect of inheritance, which flattens the output, whereas composition (holding other classes as fields) nests it.